**A fresh approval after each push**

Requiring a new approval after a push takes one of two options in a GitHub ruleset rule: dismissing stale approvals on new commits, or requiring approval of the most recent push. That option belongs in a default-branch rule demanding a pull request with one or more approvals, and the rule should exist before PR Steward, Claude's feature for committing fixes to pull requests, is enabled. The approval is not always a person's. Where a Claude Approvals policy lets Claude approve, Claude's review can satisfy it, and so can approval from a self-hosted environment session.